**Why does it matter how broad my sandbox exclusion patterns are? I trust Docker, so what's the harm in being generous?**

The risk comes from the files the program executes. In Claude Code, a command matching `sandbox.excludedCommands` runs outside the Bash sandbox with no limits, and depending on your permission rules and permission mode it may skip the prompt. Claude can first edit a script or a Docker Compose file and then run that edited file unsandboxed through the excluded command. Whatever the file now says to do happens without the sandbox's folder and network restrictions. For that reason, make each pattern as narrow as the program allows, and check whether allowing specific folders and hosts fixes the failure without any exclusion.